`frontend/scripts/build.sh` rebuilds the full report viewer used by the `/claude-api hillclimb` eval workflow for Claude apps. It is needed after customizing how artifacts display: when a flow requires something the prebuilt viewer doesn't cover, the change goes into the `ArtifactView` component in `report/frontend/atoms.jsx`, and the script is run afterward. One caveat applies before starting, which is that the frontend sources are not extracted with the claude-api skill.